Suppose an application runs on `claude-sonnet-4-6` and lets the model fix bugs directly in files. Its token estimate should include 745 input tokens over and above the base tokens, because that is the amount set for Claude 4.6 and earlier models. Those tokens come from the text editor tool, declared in the Messages API `tools` array as shown here, and newer models (Claude 4.7 onward and Claude Mythos Preview) use 974 instead:

```json
{
  "type": "text_editor_20250728",
  "name": "str_replace_based_edit_tool"
}
```